**Q: Just checking that I've got this straight: with plugin-dev's agent template, the worked trigger scenarios go inside the system prompt itself?**

Yes. In the AI-Assisted Agent Generation Template of the plugin-dev plugin for Claude Code, `systemPrompt` is the JSON field holding the agent's instructions, and it carries those scenarios. It begins with "You are...", then has a "## When to invoke" heading with prose bullets, and goes on to "Your Core Responsibilities". Each bullet is a bolded scenario name followed by a description. Written out with its line breaks, the pattern looks like this:

```markdown
You are...

## When to invoke

- **[Scenario A].** [Description]
- **[Scenario B].** [Description]

**Your Core Responsibilities:**...
```